PKCE (Proof Key for Code Exchange) is optional in Zoom's User OAuth flow, and the state parameter is recommended in that same flow, according to the Zoom plugin's OAuth flows guide in Anthropic's knowledge-work-plugins repository. The guide lists both as N/A for the remaining three flows, which are Server-to-Server (S2S) OAuth, Device Flow and the Chatbot flow.